# Four elements that sit inside a Paragraph: a `docx` comparison

In the examples of `docx-js.md`, the DOCX Library Tutorial of the resume-generator demo in anthropics/claude-agent-sdk-demos, links, images and page breaks are all placed in a Paragraph's `children` array. They differ in what they need.

| Element | Purpose | What it takes |
|---|---|---|
| `ExternalHyperlink` | Links to a web address | `children` with a `"Hyperlink"`-styled run, and `link` |
| `InternalHyperlink` | Links within the document | `children` with a `"Hyperlink"`-styled run, and `anchor` |
| `ImageRun` | Inserts a picture | `type`, `data`, `transformation`, `altText` |
| `PageBreak` | Ends the current page | No arguments in the tutorial's example |

The two link types look alike but identify their destinations differently. The external one is self-contained:

```javascript
new ExternalHyperlink({
  children: [new TextRun({ text: "Google", style: "Hyperlink" })],
  link: "https://www.google.com"
})
```

The internal one depends on a second Paragraph, which carries `bookmark: { id: "section1", name: "section1" }` to match the anchor:

```javascript
new InternalHyperlink({
  children: [new TextRun({ text: "Go to Section", style: "Hyperlink" })],
  anchor: "section1"
})
```

`ImageRun` has the most mandatory fields. The tutorial calls `type` required and lists png, jpg, jpeg, gif, bmp and svg as its values. The image content is passed in `data`, for example `fs.readFileSync("image.png")`. Size and angle go in `transformation` as `width`, `height` and `rotation`, the last in degrees. Within `altText`, the fields `title`, `description` and `name` must all be present.

`PageBreak` has the strictest placement warning. Outside a Paragraph it yields invalid XML that Word cannot open, so the correct form is `new Paragraph({ children: [new PageBreak()] })`.